At the end of an ERP migration to Arfiti, three things remain before going live: a final verification, a migration summary and advice on the next steps. The Arfiti plugin on the Claude marketplace, which brings the Arfiti finance system into Claude, provides all three through one command that finalizes the migration, /close-migration.